Monday's scheduled run of a fishing-fleet logbook summarizer ended before it sent a single request to Claude on Amazon Bedrock. The traceback points at the line that creates the client, which nobody has edited:

```python
client = AsyncAnthropicBedrock()
```

What changed is the dependency, which moved to the `anthropic` Python SDK 1.x. On 0.x, `AnthropicBedrock()` and `AsyncAnthropicBedrock()` warned and fell back to `us-east-1` when no region was configured. On 1.x that fallback is gone, and both classes raise `ValueError` at construction.

The SDK looks for a region in `aws_region=`, then in `AWS_REGION` / `AWS_DEFAULT_REGION`, then in the boto3 session / `aws_profile` configuration, and this job supplied none of them. Passing `aws_region=` or setting `AWS_REGION` to the deployment's real region fixes it. Hardcode `"us-east-1"` only after confirming that the old implicit default is what the job was actually using.